**My tools are called `fn1`, `fn2` and `helper`, each with a two-word description. The Claude API takes care of the rest, right?**

Rename them and write more. Claude uses a tool's `description` to decide when to use that tool, so two words give it very little to go on. Make each description detailed, and include when the tool should be called as well as what it does.

Names should be clear and descriptive too. `get_weather`, `search_database`, and `send_email` are good models, since each one says what the tool is for. A rewrite of `fn2` might begin like this:

```json
{
  "name": "send_email",
  "description": "Send an email to one recipient. Call this when the user asks to email someone.",
  "input_schema": {
    "type": "object",
    "properties": {
      "to": {"type": "string", "description": "Recipient address"},
      "body": {"type": "string", "description": "Message text"}
    },
    "required": ["to", "body"]
  }
}
```